# How to shut down a Claude Code teammate after a refused shutdown approval

Shutting down a member of a Claude Code agent team takes two messages. A `shutdown_request` message goes to the teammate, and the teammate itself approves it. If a session that isn't running as a teammate sends the approval, Claude Code refuses it, sends nothing, and shuts nothing down. The refusal shows in the tool result of the session that tried:

```text
Only a teammate can approve a shutdown request, and this session is not running as one. Nothing was sent. To shut down a teammate, send that teammate a shutdown_request message. The teammate is the one that approves it.
```

The steps depend on which session received the refusal.

## In the lead session

1. Check whether the teammate has already shut down. The refusal returns to Claude with the instruction to send a `shutdown_request` instead, and the turn continues, so the shutdown may have happened since.
2. In an interactive lead session, look for the line `<name> has shut down.` It appears when the teammate approves a shutdown request.
3. If the teammate is still running, ask the lead at its prompt to shut it down:

```text
Ask the researcher teammate to shut down
```

## In a former teammate you resumed yourself

A session that used to be a teammate, and that you reopened with `claude --resume`, can get the same refusal. Its approval went nowhere, and the session stays open. To end it, type this at that session's own prompt:

```text
/exit
```